Registering a tracer provider after installing the Anthropic SDK is how OpenTelemetry traces of Claude requests are enabled from code. The required permission for this route is none, so it does not depend on holding Admin access. A service that reaches Claude without going through the Anthropic SDK will not be covered, however. Claude Platform calls this code-based option SDK tracing.